**Q: So my Zoom meeting search through MCP runs without errors, but I get hardly anything back, and what I do get isn't very useful. What would you try?**

The zoom-mcp skill in the Zoom plugin for Claude suggests three remedies for sparse or low-quality search results on the Zoom MCP server.

First, enable Smart Recording and Meeting Summary, which are Zoom AI Companion features. Second, widen the date window, which in a `search_meetings` call is set by `from` and `to`. Third, reconsider what the user wants. If the request is really for post-meeting recording content, fall back to `recordings_list`, the tool that lists recordings by user and date. That fallback is advised only under that condition.